**Q: There's no Finish without terms button on my EFS terms screen, only Cancel. Will clicking Cancel throw away the Internal use setting I chose? We're on Claude Platform and only need the exemption.**

**Cancel** is the right button when **Finish without terms** is absent, and it keeps the use that you marked. Either button lets you leave the Enterprise Frontier Safeguards (EFS, in beta) terms in the Verification Portal unaccepted, and you can accept them later.

Eligible organizations marked **Internal use** get the data retention exemption. It lets an organization that already has Legacy zero data retention (Legacy ZDR) use supported Covered Models, the models that require data retention, under Legacy ZDR. Organizations with HIPAA readiness turned on aren't covered.

One catch applies to both buttons: neither creates a new organization.